Transcripts, Safety Cases and Sealed Safety Data are what Anthropic sends to your bucket from an Enterprise Frontier Safeguards (EFS, beta) workspace on Claude Platform on AWS. Transcripts and Safety Cases are for your team to read, and **Safety Case and Transcript storage** sets their destination. Sealed Safety Data consists of prompts, responses and model reasoning encrypted in Anthropic's format. It follows **Sealed Safety Data storage** and stays unreadable to your team, even in your own bucket. Select your bucket under both settings.